**If I dismiss a flag and change my mind, can I bring it back?**

*Pretty sure this risk detection flag on our self-hosted Claude Managed Agents session is wrong, though not completely sure. I figured I'd dismiss it now and revisit later.*

No, dismissing is final and can't be undone, so settle the question first. Expand the finding, check the evidence under **From the transcript**, and if needed open an excerpt and click **Open session** to read everything. Once you've concluded that the flag is a mistake, find the session's row, open its menu (⋯), and click **Dismiss session**.